Taskaid, the personal task management and day planning workspace listed in the Claude marketplace, gives Claude access to lists and day plans once it is connected. For lists, Claude can read them together with their notes, create a new list, rename one or change its note. For planning, Claude can read the plan for a given day, write that plan or edit it.